**What did variant v1 actually change in the "as-tool" example run of single-agent-loop-kit's support desk?**

It changed one thing. In the support-desk example of anthropics/single-agent-loop-kit, the as-tool run's v1 variant calls the `diagnostics` subagent as a tool named `diagnose_device`. A subagent here is a secondary agent with its own prompt, and before the change the router reached `diagnostics` by delegating to it as a specialist. In v1 the router makes a tool call and gets back a structured result that has been checked against a schema. This change corresponds to step 4 of the single-agent-loop skill, and v1 was compared with the `baseline` variant.